Players in a tabletop role-playing community ask a chat bot for odds such as the chance that four dice beat a target number. The developer wants Claude to simulate the rolls instead of estimating them, and had planned to rent a locked-down server to run whatever code Claude writes.

The Claude API's code execution tool makes that server unnecessary. It is a server-side tool, meaning that it runs on Anthropic's infrastructure, and Claude executes the code in a secure, sandboxed container there. The bot executes nothing itself. Declaring the tool takes two fields and no input schema, as in this Python SDK request:

```python
messages = [{"role": "user", "content": "Simulate the odds that 4d6 totals 18 or more."}]
tools = [{"type": "code_execution_20260120", "name": "code_execution"}]

response = client.messages.create(
    model="claude-opus-5-6", max_tokens=16000, messages=messages, tools=tools
)
```

Once that definition is in the `tools` array, Claude handles running the simulation.